**Need a curl one-liner to drop a pending invite**

*I've got the invite ID and my API key in environment variables. What does the full command look like for deleting an organization invite with the Claude API, including auth?*

With the ID in `INVITE_ID` and the key in `ANTHROPIC_API_KEY`, call the Delete Invite endpoint, one of the Claude API's beta organization endpoints:

```bash
curl https://api.anthropic.com/v1/organizations/invites/$INVITE_ID \
    -X DELETE \
    -H 'anthropic-version: 2026-10-21' \
    -H "Authorization: Bearer $ANTHROPIC_API_KEY"
```

The key travels in an `Authorization: Bearer` header; keep the double quotes on that line so the shell expands the variable. `-X DELETE` sets the method, and the invite ID ends the URL. The `anthropic-version` header is optional. This command deletes an invite that is pending.